The bills at a board game rules assistant keep landing above the cap set on each session. The cap does take effect, but many helper agents are mid-request when it is reached.

This is how session budgets interact with dynamic workflows (beta) on self-hosted Claude Managed Agents. A workflow run is the background execution of an agent-written script that starts many agents, and at the budget each running agent finishes its current model request. Letting fewer agents work at once shrinks the overrun.

The operator lowers two values in the server's settings file:

* `workflows.max_live_threads_per_run`, which applies to each new run
* `workflows.max_live_threads`, which applies to all of a session's runs

Afterward, the operator applies the change.